**Timeline: resolving gaps with the tres-recon-gaps skill**

The tres-recon-gaps skill, part of the TRES Finance plugin for Claude Code, handles reconciliation gaps: differences between a wallet's calculated ledger balance and its historical on-chain balance. Once the skill has rendered its HTML dashboard of gaps, a session runs in this order.

1. **Review the rows.** A row whose `pendingTransactionsCount` is above zero carries an amber warning badge. The badge is there because pending transactions may reduce the gap once they are confirmed.

2. **Pick a remedy.** The skill offers two. A one-time plug goes through the `createPlug` GraphQL mutation. An auto gap-fill rule goes through `createReconciliationGapFillRule`.

3. **Copy and paste.** The user copies a prompt from the dashboard and pastes it into the Claude chat. The dashboard itself makes no HTTP requests.

4. **Execute.** On receiving the pasted prompt, Claude is told to run the matching mutation immediately. The skill asks for no further confirmation, on the reasoning that the user already chose the action in the dashboard.

5. **Sync.** When the user signals that they have finished adding plugs, with words such as "done", "that's all" or "looks good", Claude runs a data collect:

```graphql
mutation TriggerDataCollect {
  triggerDataCollect {
    success
    message
  }
}
```

If an equivalent mutation is needed instead, the skill suggests introspecting with `get_schema_summary`. After the call completes, Claude tells the user: "Data collect triggered — TRES will now sync the latest on-chain balances. The reconciliation gaps should update shortly."